**`role: "system"` entries in `messages`**

An entry in `messages` with `role: "system"` is a system message, and it lets code add its own instructions mid-conversation without touching `system`. It is the fix for code that rebuilds the system prompt with the date, a mode, or instruction files when calling Claude models with preserved thinking, such as Claude Sonnet 5.5, because changing `system` fails the prefix check on returned thinking blocks. Append the instructions as a system message and state new values in the newest turn. Text that other people can edit is an exception and is handled differently.